**Q: I've always weighted WACC with total debt, and I figured Anthropic's dcf-model skill does the same. Does it?**

A: No, it weights with net debt. The dcf-model skill in the model-builder plugin of the anthropics/financial-services repository subtracts cash from debt first, then measures both weights against enterprise value to reach the weighted average cost of capital (WACC):

```
Market Value Equity = Current Stock Price × Shares Outstanding
Net Debt = Total Debt - Cash & Equivalents
Enterprise Value = Market Cap + Net Debt

Equity Weight = Market Cap / Enterprise Value
Debt Weight = Net Debt / Enterprise Value

WACC = (Cost of Equity × Equity Weight) + (After-Tax Cost of Debt × Debt Weight)
```

The equity side uses market value, the current stock price times shares outstanding, and the debt side uses the after-tax cost of debt.